**Q: Writing a response parser for a Claude Mythos 5.1 agent. With `thinking.display` at `"updates"`, what should I expect ahead of each tool call?**

Expect at most one `thinking` block before a tool call. The `"updates"` value was added in beta on September 1, 2026 as the third option for `thinking.display`, and it needs the `thinking-display-updates-2026-08-18` header.

Your parser should handle two cases. Reasoning comes back with an empty `thinking` field, exactly as it does under `"omitted"`. The short progress updates that the model writes between tool calls come back as text. Claude Mythos 5.1 writes such updates, and so do Claude Fable 5.1 and Claude Fable 5.